The Claude Cookbooks contributing guide sets two expectations about the scope and follow-up of a pull request (PR). Under "Keep PRs focused" it asks for "One feature/fix per PR". Under "Respond to feedback" it asks contributors to "Address review comments promptly". The guide is the file CONTRIBUTING.md in the anthropics/claude-cookbooks repository on GitHub.